**Security Guidance** is a plugin from Anthropic for Claude Tag, the product that lets Claude work in Slack channels. A plugin is a packaged set of skills, meaning reusable instructions for a tool or process. This one has Claude review the code it writes, looking for vulnerabilities such as injection, cross-site scripting, and hardcoded secrets. Its role is advisory: it flags problems and suggests fixes, but it doesn't block a commit or a push. The plugin is off by default, so it runs only in channels where it has been added.